**`results_url` on a Message Batch**

`results_url` is a field on the batch object of the Message Batches API, returned in Python by the beta-namespace method `client.beta.messages.batches.retrieve`. In the Claude Cookbook example output from October 8, 2024, the ended batch had a `results_url` following the form `https://api.anthropic.com/v1/messages/batches/{batch_id}/results`. The batch ID placed in that path began with `msgbatch_`, which produced this value:

```text
https://api.anthropic.com/v1/messages/batches/msgbatch_01GgqTz9XzriGNHzTSGZsJJ8/results
```